# Prompt caching and tools that arrive late

In the Claude Messages API, the `tools` array sits first in the cached prefix of a request, so editing it invalidates the prompt cache for the whole conversation. The beta header `inline-tools-2026-09-15` offers another route on models that support mid-conversation system messages, such as `claude-opus-5-6`. A `tool_addition` block in an appended `role: "system"` message holds the tool's full definition, which is called defining it by value. Neither `tools` nor any earlier message changes, the cache still hits, and the appended message is the only new input to process.

One arrangement breaks that pattern: a `tools` array with no non-deferred tool. A deferred tool is one declared with `defer_loading: true`, withheld from the model until something surfaces it. When all tools are deferred, the request fails with a 400 error unless it sends `inline-tools-2026-09-15` and has a `tool_addition` block in `messages`. In that permitted case, the first by-value definition costs one complete cache miss. Keeping one non-deferred tool in `tools` avoids the miss, and a tool search tool qualifies.

By-value definition is meant for tools that are unknown at the first request or that change afterward. Anything known at the outset goes in `tools`. To hold such a tool back, mark it `defer_loading: true` and surface it later with a `tool_addition` that names it by reference.

A by-value definition can also mark a cache breakpoint. Set `cache_control` in one place, either on the `tool_addition` block or within the definition, and never in both. It counts toward the request's breakpoint limit. Deferred definitions are excluded: they can't carry `cache_control`.